`client.beta.agents.create` comes first and `client.beta.sessions.create` second when setting up GitHub access in Claude Managed Agents (beta) with the Python SDK. The agent declares the GitHub MCP server, which is used for making pull requests. The session then references that agent and mounts the repository into its sandbox through `resources`:

```python
agent = client.beta.agents.create(
    name="Code Reviewer",
    model="claude-opus-5-6",
    system="You are a code review assistant with access to GitHub.",
    mcp_servers=[{"type": "url", "name": "github", "url": "https://api.githubcopilot.com/mcp/"}],
    tools=[{"type": "mcp_toolset", "mcp_server_name": "github"}],
)

session = client.beta.sessions.create(
    agent=agent.id,
    environment_id=environment.id,
    resources=[{
        "type": "github_repository",
        "url": "https://github.com/org/repo",
        "authorization_token": "ghp_your_github_token",
    }],
)
```